**`client.messages.count_tokens` for measuring a static prefix**

`client.messages.count_tokens` is the Anthropic Python SDK call that the Claude Cookbook guide "Cost Optimization on the Claude API" (published August 9, 2026) uses to weigh an agent's static prefix, meaning its system prompt plus tool definitions. The call passes a minimal placeholder user message, `"hi"`, and reads `.input_tokens` from the result. `MODEL` holds a model ID, `SYSTEM_PROMPT` the system prompt string and `TOOLS` the list of tool definitions.

```python
import anthropic

client = anthropic.Anthropic()

n_tokens = client.messages.count_tokens(
    model=MODEL,
    system=SYSTEM_PROMPT,
    tools=TOOLS,
    messages=[{"role": "user", "content": "hi"}],
).input_tokens
```